A corpus of 31M+ documents from 160+ jurisdictions, spanning EU consolidated law, supreme and constitutional court case law and official doctrine, reaches Claude through the Legal Data Hunter MCP connector. Case law hyperlinked throughout to real sources, so that it can be verified, comes through Midpage. Judge and opposing-counsel analytics and motion drafting draw on dockets, rulings, verdicts and filings from what Anthropic calls the largest US state trial-court dataset, supplied by Trellis.